# Decision guide: which CloudTrail logging to enable for Claude Platform on AWS

Choosing a logging setup for Claude Platform on AWS (Anthropic's platform, accessed and billed through an AWS account) comes down to which operations you want on record. AWS CloudTrail sorts them into two classes.

**If you only need administrative history, the default is enough.** These operations are logged as Management events without extra setup:

- workspaces
- external keys
- telemetry destinations
- compliance
- vaults and webhooks
- rate limit increase requests

**If you want a record of the workload itself, configure data event logging.** The following are Data events, which CloudTrail records only after explicit configuration and which add CloudTrail charges:

- inference and batches
- files, skills and models
- user profiles
- usage and cost reports
- Claude Managed Agents operations, apart from vaults and webhooks

A team that wants to see who created a workspace can stay with the default. A team that wants to trace individual Messages API calls needs Data events and should budget for them.

**No CloudTrail setting covers everything in the Claude Console.** CloudTrail can capture every request that passes through the AWS gateway. Some Console pages send their requests straight to Anthropic instead, and those requests are outside its reach.

**Choose a window of 30 days or more.** Anthropic recommends logging activity on at least a 30-day rolling basis, which supports both usage analysis and investigation of issues.

**Data exposure does not weigh against enabling it.** You configure CloudTrail inside your own AWS account. Switching it on gives neither AWS nor Anthropic access to your content beyond what billing and service operation need.